On her second day, an intern at a fitness company clones the code for live video classes and finds two blank credential lines in the settings file. She has no idea where the values come from. The Zoom UI Toolkit environment-variables reference, part of the partner-built Zoom plugin in Anthropic's knowledge-work-plugins repository, gives one location for both: Zoom Marketplace -> Video SDK app -> App Credentials.

She opens Zoom Marketplace, selects the company's Video SDK app, and goes to App Credentials. From there she copies one value into `ZOOM_VIDEO_SDK_KEY`, the identity used for token generation, and the other into `ZOOM_VIDEO_SDK_SECRET`, which the server uses to generate tokens and signatures. Both keys are required in `.env`. The same reference warns that the secret has to be kept off the client, so she places it only in the server's configuration.